**Our admin wants Claude Code usage labeled for reporting. How do I tag a session, and why might the option be missing?**

The command is `/tags [tag=value ...|clear]`. It lets you choose up to five of your admin's tags for the session's usage reports; run `/tags` by itself to pick from a list.

Several conditions apply. The command is available on Enterprise plans, depending on your organization's data and compliance setup, and it isn't available in cloud sessions. It also requires Claude Code v2.1.345 or later, a claude.ai sign-in and feature-flag fetching. Finally, a tag must exist with predefined values that is set to **Optional** or **Required** for **Chats and sessions**.